**Does a Claude API OAuth token go in `x-api-key` like everything else?**

No, it uses a different header. An API key travels in `x-api-key:`, while an OAuth token, such as the one the `ant` CLI holds after a login, goes on `Authorization: Bearer`. Converting a raw curl or httpx script from a key to a token therefore means changing the header itself. Pasting the token where the key used to be isn't the conversion.

In curl, replace the `x-api-key:` line with this one:

```sh
-H "Authorization: Bearer $(ant auth print-credentials --access-token)"
```

The `--access-token` flag makes `ant` print the bare token that the header expects.